"Can you summarize this for me?" was the best prompt for Claude, according to Ben Smith, VP of Engineering at the cybersecurity company Stairwell. Simple instructions of that kind produced better results from Claude, whereas other AI models needed complex prompting and detailed guidance on data structure and which fields to extract. This comparison is reported in Anthropic's case study of Stairwell.